**`--transform id -r`: the scalar-capture pair in `ant`**

`--transform` and `-r` work together in the `ant` CLI for the Claude API when one value has to end up in a shell variable. The first selects the field with a GJSON path. The second, spelled `--raw-output` in full, prints a string result without its surrounding quotes, as jq does. Wrapped in command substitution, the pair stores the bare ID of a newly created agent (a beta resource):

```sh
AGENT_ID=$(ant beta:agents create --name "My Agent" --model '{id: claude-sonnet-5-6}' \
  --transform id -r)
```